**Claude skips a skill you expected it to apply**

You ask Claude for a presentation and your brand skill, which holds your own workflow, goes unused. One remedy is to name it outright, as in "Use my brand guidelines skill to create a presentation." The cause may also lie in the skill itself: instructions that are unclear or poorly structured, or a description field that doesn't spell out when the skill applies. Confirm too that the skill is switched on, which you can see in Customize > Skills.